A finance director spots unexpected international calls on the phone bill, and staff complain about one number that rings every desk. She asks the Zoom Phone administrator to control where people can dial and to shut out the nuisance caller through the company's internal tool.

Both tasks map to `phone:write:admin` in the Zoom plugin's classic OAuth scopes reference (anthropics/knowledge-work-plugins). That scope is associated with APIs that update outbound calling countries or regions at the account, site, common area and user levels, such as "Update account level outbound calling countries or regions". It lists updates to outbound calling exception rules at the same four levels. For blocking it offers "Create a blocked list", "Update a blocked list", APIs to add, update and delete an account's inbound block rule, and "Mark a phone number as blocked for all extensions", which fits the nuisance caller.